**A worked example of a support chatbot that acts on orders**

A developer who wants a Python chatbot that can find a customer's contact details, report on an order and cancel an order for the customer has a worked example in the Claude Cookbook. Each of those jobs maps to one function that the developer's code runs at Claude's request (a client-side tool): customer lookup is `get_customer_info`, order retrieval is `get_order_details`, and cancellation is `cancel_order`. The example uses the Claude API, dates from April 3, 2024, and is titled "Creating a customer service agent with client-side tools".